**Before writing the linking code**

Building the path from a customer's approval to requests charged to their Claude organization starts in the app's configuration. Check that the OAuth app has a default workspace. Confirm it has an operator service account, which the back end sends billed requests as. Make sure client authentication is in place too. With those three present, the app counts as set up for Linked billing, the Claude API beta behind this flow.